A recruiting software team suspects that the secret for its private link to Claude has leaked, and it has already shut the containers down. Its application code and running agents still point at the candidate-search tools behind that link.

In the breach response for MCP tunnels on Claude Platform (research preview), the step after stopping the tunnel stack is detaching the upstream MCP servers, the servers that sit behind the tunnel. Detaching covers two places. The servers must be removed from any Managed Agent sessions that use them. Their URLs must also stop being passed in the `mcp_servers` block of Messages API requests.

The recruiting team uses both, so it removes the servers from its sessions and edits the code that builds `mcp_servers`. Archiving the tunnel comes next.